**Q: What are the IAM actions for managing vaults on Claude Platform on AWS, and which endpoint does each one unlock?**

Vaults hold credentials, and their routes map to AWS IAM actions with the `aws-external-anthropic` prefix:

| Action | Route |
| --- | --- |
| `CreateVault` | `POST /v1/vaults` |
| `ListVaults` | `GET /v1/vaults` |
| `UpdateVault` | `POST /v1/vaults/{id}` and the credential write routes |
| `ArchiveVault` | `POST /v1/vaults/{id}/archive` |
| `DeleteVault` | `DELETE /v1/vaults/{id}` |

`UpdateVault` is the broad one. Besides modifying the vault, it authorizes creating, updating, archiving and deleting individual credentials under `/v1/vaults/{id}/credentials`. The create, archive and delete actions each cover one route that acts on a whole vault. Reading a single vault or its credentials uses a further action, `GetVault`.